A logistics company runs a mix of tool servers, some updated recently and some left alone for months. Tomasz, who writes the dispatchers' assistant in Rust, has considered a configuration flag per server saying which handshake to use.

His Model Context Protocol (MCP) client can negotiate this instead. The rmcp crate offers `serve_with_lifecycle`, and its `ClientLifecycleMode::Auto` mode first probes `server/discover` for protocol version `2026-07-28`. It falls back to the `2025-11-25` `initialize` handshake otherwise. Here `config` is the client's `ClientConfig` and `process` is the server spawned as a `TokioChildProcess`:

```rust
let session = config
    .serve_with_lifecycle(
        process,
        ClientLifecycleMode::Auto {
            preferred_versions: vec![ProtocolVersion::V_2026_07_28],
            legacy_version: Some(ProtocolVersion::V_2025_11_25),
        },
    )
    .await?;
```

`preferred_versions` holds the current revision and `legacy_version` holds the fallback. This negotiation matches what the Python and TypeScript clients of the official MCP client tutorial do.